**The closing sections of a Modernization Brief**

The code-modernization plugin for Claude Code, published in the GitHub repository anthropics/claude-plugins-official, includes a command called `/code-modernization:modernize-brief`. It writes `analysis/$system/MODERNIZATION_BRIEF.md`, where `$system` is the name of the system given to the command. This Modernization Brief is the single document that a steering committee approves and engineering executes. It has eight numbered sections, and the last three deal with checking the work, settling doubts and signing off.

Section 6, Validation Strategy, says how each phase of the plan will be checked. It draws on five methods: characterization tests, contract tests, dual-execution diff, property-based tests and manual UAT (user acceptance testing). The brief names the combination that applies phase by phase.

Section 7, Open Questions, gathers everything that needs a human decision before Phase 1. Each item is a checkbox for the approver to tick. One source of such items is the rule review: a business rule that a person marked `wrong` or `discuss` through `/code-modernization:modernize-review` is listed here with the reviewer's note, and the phase covering its module is blocked on it.

Section 8, the Approval Block, records the sign-off in a fixed form:

```
Approved by: ________________  Date: __________
Approval covers: Phase 1 only | Full plan
```

The first line leaves blanks for the approver's name and the date. The second offers two scopes, so an approval can extend to the first phase alone or to the whole plan.